Tomás manages projects at a hotel booking company and writes no code himself. His work lives in the ticket board, the test reports and the dashboards that show whether the site is healthy. He wonders whether the AI tool that the developers want for updating old code will leave those systems out of the loop.

Anthropic's Code Modernization Playbook says the integration of an agentic coding solution extends beyond development tools to the entire software delivery lifecycle. It names three kinds of systems to connect with: project management systems, testing platforms and monitoring systems. The stated purpose is to ensure that AI assistance enhances existing workflows rather than disrupting them. Tomás can therefore ask, during evaluation, how the tool connects to each of those three kinds of systems that his team relies on.